`ModelInfo` is the object that the Claude Models API returns from Get a Model (`GET /v1/models/{model_id}`). It describes the one model that was requested. The example 200 response contains eleven top-level fields: `id`, `capabilities`, `created_at`, `deprecated_at`, `display_name`, `lifecycle`, `line`, `max_input_tokens`, `max_tokens`, `retires_at` and `type`. In that example, `type` holds the value `"model"`.